A 14% saving per support ticket, with no measurable movement in accuracy, was available on Claude Sonnet 5 from prompt edits alone. Anthropic measured it in August 2026 on 44 deterministically graded tickets, comparing Claude Sonnet 5 before and after cleanup of system prompts that carried patterns from Claude Sonnet 4.6. The accuracy differences fell within noise and should not be read as a gain or a loss. That cleanup, checking a prompt against the model now running it, is a prompt audit.